Sun-hee wants her language school's Model Context Protocol (MCP) server named after the school's domain, and she needs the text string to hand to whoever edits the DNS settings.

DNS authentication for the official MCP Registry (currently in preview) uses a TXT record built from a public/private key pair. For an Ed25519 key, she runs these commands in the server project directory:

```bash
MY_DOMAIN="example.com"
openssl genpkey -algorithm Ed25519 -out key.pem
PUBLIC_KEY="$(openssl pkey -in key.pem -pubout -outform DER | tail -c 32 | base64)"
echo "${MY_DOMAIN}. IN TXT \"v=MCPv1; k=ed25519; p=${PUBLIC_KEY}\""
```

The first `openssl` command writes the key pair to `key.pem`, and the second extracts the base64 public key. This path requires OpenSSL 3.0 or later. The default `openssl` binary on macOS is LibreSSL, which fails with `Algorithm Ed25519 not found`. The printed record belongs on the domain apex, not under a selector.